**The terminal went quiet. How can I tell that my nf-core pipeline really finished?**

Step 6, Verify Outputs, of the nextflow-development skill in Anthropic's bio-research plugin checks completion with two commands. The first lists `multiqc_report.html` in the `results/multiqc/` folder to confirm that the report exists. The second searches the Nextflow log file, `.nextflow.log`, for the line "Pipeline completed successfully".

```bash
ls results/multiqc/multiqc_report.html
grep "Pipeline completed successfully" .nextflow.log
```

The path begins with `results` because the skill's run command sets `--outdir results`. After these two checks, the step moves on to the key output files of each pipeline.